**Q: I'm rotating the signing key on a Claude Tag JWT bearer credential. Can I send just the new key? Anything to watch for?**

You can send it alone, but check the `token_endpoint` URL first, because a new key sent by itself keeps the current `token_endpoint`. On the Claude API's beta Update Bundle Credential endpoint, `private_key` is an unencrypted RSA private key in PEM format, and the API never returns it.

```json
{
  "auth": {
    "type": "oauth2_jwt_bearer",
    "private_key": "<new unencrypted RSA private key in PEM format>"
  }
}
```

Outside of rotation, an `oauth2_jwt_bearer` update requires `private_key` whenever it changes another field of `auth` or lets the credential match requests that it did not match before.